Despite its name, an OpenTelemetry turn span doesn't always stretch across a full turn. For Claude Managed Agents sessions that use async tools, in beta under the header `managed-agents-2026-04-01`, the span covers one period of the `running` status. A turn made of several such periods, as happens when it goes idle at `requires_action`, is represented by several turn spans. Spans of calls that the API runs are children of the turn span in which they run.